**Putting an apostrophe or percent sign in a Salesforce query string**

A value that contains a single quote has to be written with `\'` when it appears in a quoted SOQL string. Three other characters follow the same pattern: a backslash is doubled to `\\`, a percent sign becomes `\%`, and an underscore becomes `\_`. The percent sign is also the wildcard for the `LIKE` operator. Together these four substitutions are the SOQL escaping rules for string literals, as documented by the salesforce plugin in Anthropic's claude-tag-plugins repository.

```
SELECT Id FROM Account WHERE Name = 'acme\'s'
```